**`borderStyle` on a Claude Code mod's `Box` element**

`borderStyle` makes `Box`, the layout element of a Claude Code mod's interface, draw a border around its contents. The value `'round'` gives a rounded border. This JavaScript call frames one line of text and also sets `paddingX: 1`:

```javascript
Box({
  borderStyle: 'round',
  paddingX: 1,
  children: [Text({ children: ['text'] })],
})
```

Placed inside a column `Box` in a pane, the border stretches to the pane's full width. A pane is a sidebar beside the transcript in a wide fullscreen terminal, and a framed region above the prompt otherwise.